A first-year student tells his study tool that he wants hard questions and pushback, then later admits, "I panic under pressure." Which answer should shape how he is taught? The law-student plugin in Anthropic's claude-for-legal repository covers this case in its cold-start-interview skill. The plugin has two learning styles: "drill-me," where Claude asks, pushes back and withholds the answer, and "explain-to-me," where Claude explains first and then checks understanding. Before writing the config, Claude is told to re-read all the captured answers, and a "drill-me" learner who also reports panicking under pressure is the skill's own example of a contradiction. The instruction is to surface both answers and ask the student which one governs the default. The student settles the conflict, and the style can still be switched per session.